Macaly Cloud is a Claude marketplace plugin for building and publishing websites and web apps, and Macaly supplies the infrastructure behind it. The listing names three things that Macaly provides: the cloud development environment, the database and the production hosting. As a result, it says, users can build and run a project without setting up their own servers.